The `ecosystem-powered-pipeline-prioritization` skill in the Crossbeam Skills plugin works in two steps. First it scans a configured list of accounts for Crossbeam ecosystem intelligence and signals, namely partner deal activity, overlap populations and recent partner movements. Then it ranks those accounts by signal strength. The plugin is listed in the Claude marketplace for partnership and go-to-market teams.